Claude for Excel, the Excel add-in for Pro, Max, Team, and Enterprise plans, handles both repair work and construction work. It identifies errors along with their root causes and resolves them. It generates new spreadsheet models, and it populates templates that already exist. It also works across multi-tab workbooks, so a task is not confined to a single sheet. A sample request is "Find the source of the #REF! error in the summary tab."